Nimble, according to its listing in the Claude marketplace, connects AI agents to the live web. The listing names four capabilities through which the connector does this: search, extraction, mapping and crawling. It describes these capabilities as "vertically-tuned". Nimble is offered on claude.com as a connector that users can add to Claude.